**Reporting a Claude Code memory problem on GitHub**

Memory problems in Claude Code are reported as issues at https://github.com/anthropics/claude-code/issues. After you run `/heapdump`, the command that investigates memory use, just one of its two files belongs in the report. The `.heapsnapshot` file must not be attached. The one to include holds the numbers behind the printed summary and is free of conversation content and credentials: the `-diagnostics.json` file.